**Q: `fine-grained-tool-streaming-2025-05-14` has May in the name, so a May 2025 build of the Anthropic Python SDK supports it, yes? Same logic for the 1M context beta?**

No, the date in the identifier is not the SDK release date. The Anthropic Python SDK added support for `fine-grained-tool-streaming-2025-05-14` in version 0.54.0, released on 2025-06-10. The May 2025 releases (0.51.0 and 0.52.0) predate that support.

The same gap applies to the context beta, though it is shorter. The `context-1m-2025-08-07` beta was added to the Python SDK in version 0.63.0 on 2025-08-12, five days after the date in its name. Go by SDK version number: 0.54.0 for fine-grained tool streaming and 0.63.0 for the `context-1m-2025-08-07` beta.